**Q: I'm new to this and a bit confused. Claude Academy's financial modeling example connects Daloopa, S&P Global and Box. Aren't those redundant?**

They aren't, because the example prompt gives each connector a separate job. Daloopa covers the target company, MediTech Solutions: its historical revenue, EBITDA margins, customer metrics and growth rates. S&P Global covers the peer group, meaning public healthcare SaaS comparables with their current trading multiples, growth rates and margin profiles, which the user needs to validate a 7.0x exit assumption. Box holds the firm's own investment committee (IC) template. The prompt tells Claude to search the "IC Templates" folder there and use the private equity model format as the structure of the Excel model.